The Acme Insurance manual at `cost_optimization/assets/policy_manual.md`, a sample file for a fictional insurer in Anthropic's claude-cookbooks repository, devotes Section 3 to payout calculation rules. Topics there include the total loss threshold, replacement cost versus actual cash value (ACV, meaning replacement cost minus depreciation), supplements for damage found after teardown, subrogation and recovery, salvage and towing, and diminished value. Section 4 follows with a table of made-up exclusion and denial codes, EXCL-01 through EXCL-12, each with a policy form reference and notes.